Output token counts can include more than the final answer, even when a request says nothing about reasoning. On Claude Sonnet 5, roughly half of the responses in Anthropic's answer-format test on a 20-issue triage job contained thinking, although the requests had no thinking setting. Leaving the setting out means the model's default applies. Whatever the model produces under that default is tallied with output tokens, so thinking was part of the measured totals.